**Were the interactive charts a one-off, or has Anthropic been changing how Claude's answers look in other ways too?**

Anthropic described them as one piece of a wider effort. In its March 12, 2026 announcement, it called Claude's in-line charts, diagrams and visualizations part of a broader set of recent improvements to Claude's responses. Earlier in 2026, Claude began using purpose-designed formats for some topics. Recipes, for example, appear with ingredients and steps, and Claude provides a visual when you ask it for the weather. Anthropic also noted that users can interact directly with apps like Figma, Canva and Slack within their discussions.